**Q: I'm an Admin on Claude Enterprise. I can see the Projects setting but can't change it. Bug?**

That's expected. On Enterprise plans, Admins can view the setting for the new version of Claude projects but can't change it, and the same limit applies to custom roles that can manage members. Three kinds of users can switch it on: an Owner, a Primary Owner, or someone whose custom role has Owner access. During the public beta, Projects stays off for an Enterprise organization until one of them turns it on, so ask a person in one of those roles to enable Project coordinator.